An infrastructure engineer at an energy-billing company has two habits for stubborn Terraform resources: force one to be recreated, or strip out the guard against destroying it. She is now maintaining `customer-bucket-setup-gcs.tf` and suspects that a permission is stale.

That file comes from the Claude Console and manages the Google Cloud Storage bucket for customer-owned storage, the Enterprise Frontier Safeguards (beta) feature that keeps a workspace's Sealed Safety Data in your own account. It also creates grants, which give Anthropic's accounts access to the bucket.

Both habits are ruled out here. `prevent_destroy` stays in the file. A grant must never be the target of `terraform taint` or `terraform apply -replace=...`. Changing what the file created can lose data or end Anthropic's access. After an apply, grants need a 10-minute wait to take effect, so she should allow that time before testing.